For someone using a screen reader, the place to get an overview of a Claude Slides deck is the list of slide thumbnails, where the Left and Right arrow keys move from slide to slide. The editor also has a view that displays all slides together, called "Canvas," but a screen reader finds nothing to read in it, so it can't serve that purpose.